**Q: Where does the litigation-legal plugin save my role, and does anything use it after setup?**

The `/cold-start-interview` skill in anthropics/claude-for-legal writes it to a `## Role` section at the top of the practice profile, the CLAUDE.md file that the interview produces. The value is one of four:

```
in-house | firm-associate | solo | other
```

The role stays in use once the interview ends. Downstream skills in the plugin read this section to pick their defaults. Examples include the chronology mode, which commands count as primary for you, and which vocabulary appears in the work.